# How managed settings make Claude Code sign in through a gateway

A Claude apps gateway is a server that an organization deploys so that developers sign in to Claude Code through the company's identity provider. A developer's machine learns about the gateway from its managed settings, through `forceLoginMethod` and `forceLoginGatewayUrl`. Four common symptoms trace back to how these keys interact with the machine.

**The keys are absent.** When `forceLoginMethod` or `forceLoginGatewayUrl` isn't set on the machine, `/login` opens the standard account picker and the **Cloud gateway** screen never appears. The administrator deploys the managed settings file to that device.

**The keys are present but the build is too old.** A Claude Code build that predates gateway support prints `Gateway login is configured in managed settings, but this Claude Code build does not include Cloud gateway support.` at startup. The developer updates to a release that includes Cloud gateway support.

**The keys are present but the session has no gateway sign-in.** With `forceLoginMethod: "gateway"` or `forceLoginGatewayUrl` in force, requests fail with `Not signed in to the Cloud gateway — run /login.` An older claude.ai login on the machine does not count, so the developer runs `/login` and finishes the gateway flow.

**Another credential is in the way.** Startup exits with `Administrator policy requires a Cloud gateway sign-in on this machine` if the environment sets `ANTHROPIC_API_KEY` or `ANTHROPIC_AUTH_TOKEN`, if settings configure an `apiKeyHelper`, or if a key from an earlier Claude Console login is still saved. The developer unsets the variable, deletes the `apiKeyHelper` entry, or runs `claude auth logout`, covering each case that applies. After that, a session that picks a cloud provider with `CLAUDE_CODE_USE_*` starts without signing in, while any other session needs `claude` followed by `/login`.